**Worked scenario: one refusal handler for a service that lets users pick the model**

A writing tool offers a model menu and sends each request through the Claude Messages API. The menu can draw on any supported ID.

- Newer and older Opus: `claude-opus-5-6`, `claude-opus-5-5`, `claude-opus-5`, `claude-opus-4-8`, `claude-opus-4-7`, `claude-opus-4-6`, `claude-opus-4-5-20251101`
- Sonnet: `claude-sonnet-5-6`, `claude-sonnet-5-5`, `claude-sonnet-5`, `claude-sonnet-4-6`
- Haiku: `claude-haiku-5-5`, `claude-haiku-4-5-20251001`
- Fable: `claude-fable-5-2`, `claude-fable-5-1`, `claude-fable-5`
- Mythos: `claude-mythos-5-2`, `claude-mythos-5-1`, `claude-mythos-5`, `claude-mythos-preview`

The team asks whether refusals need separate handling per family. For finding the cause, they do not. A refusal is a response with `stop_reason: "refusal"`, and on every model it comes with a `stop_details` object that tells which policy category set it off.

The handler therefore works in this order:

1. Read `stop_reason`.
2. If the value is `"refusal"`, read `stop_details` for the policy category, and note the response's `id` and `model` beside it.
3. Otherwise, as with `"end_turn"`, display the text from the `content` blocks.
4. Add `input_tokens` and `output_tokens` from the `usage` object to the tool's running totals.

The remaining top-level fields, `type` (`"message"`), `role` (`"assistant"`) and `stop_sequence`, play no part in this branch.